**Q: My fix stops thinking blocks from being invalidated, but our quality eval shifted. The break is gone, so we keep it?**

Usually you revert it. In a Claude API preserved-thinking migration, for models such as Claude Fable 5.1, `prefix_diff.py` compares the requests where a conversation first breaks and prints an attribution line for each edit to earlier content. The basic rule is to keep a fix whose line goes to MATCH.

Your case falls under a second rule. When a fix clears its line and also moves the quality eval, record the result and revert the change. The exception is a change made for safety, which is recorded but not reverted on that ground.